**Thinking summaries: consequences for clients and interfaces**

Thinking summaries on Claude Opus 5.6 are delivered only after the reasoning ends, a change for code from Claude Opus 5.5 and earlier Opus models back to 4.1, Claude Sonnet 5.5 and Claude Sonnet 5. What to do depends on the client:

* **LiteLLM, or a client that waits for text:** Raise the timeout.
* **An interface that streams summaries:** Show progress another way, or swap the summaries for thinking titles, which are in beta.